Free wins and tradeoffs, the two kinds of Claude API cost lever, are handled differently on a path that no eval covers. A free win, such as prompt caching, lowers spend without lowering quality. It may still be applied, but it is measured on cost only and reported that way, and a manual before/after spot-check of a handful of real answers can gate it. A tradeoff (effort, budgets or model) exchanges cost for intelligence. No spot-check can clear it, and it remains an unapplied proposal until an eval exists.